A procurement specialist learns that an upcoming feature will rely on an AI supplier the company has never contracted with. She has the draft agreement on her desk and wants to know whether the legal review of the launch will look at it or only at the feature.

In Anthropic's claude-for-legal repository, the launch-review skill of the product-legal plugin includes this case in its handoff to AI governance. For a launch with an AI component where a new AI vendor is involved, Claude is told to run:

```
/ai-governance-legal:vendor-ai-review [vendor agreement]
```

The argument is what sets this command apart: it takes the vendor agreement, whereas the triage command in the same handoff, `/ai-governance-legal:use-case-triage [feature]`, takes the feature. The trigger is a vendor that is new. Like every output of the plugin, what results from the launch review is a draft for attorney review, not a legal conclusion.